**Was caching MCP tool lists a real problem for implementers, or only a theoretical one?**

SEP-2567, the Model Context Protocol proposal created on 2026-03-11, cited two concrete cases. The MCP Python SDK's February 2026 design issue for client-side list caching (modelcontextprotocol/python-sdk#2108) left an open question about the cache key: should it be per-session or per-server-URL? Separately, gateway implementers shipped per-session caching, as recorded in an April 2026 issue (agentgateway/agentgateway#1510), specifically because the spec gave them no basis for assuming that a list stayed valid across sessions. Both cases trace to the same cause: endpoints like `tools/list` were permitted to vary by session, so a cached result could not safely be reused in another one.